**Five mistaken beliefs about Enterprise Frontier Safeguards, corrected**

Each statement in bold below is wrong for Enterprise Frontier Safeguards (EFS), a beta feature, on Claude Platform on AWS.

**"Once the organization has access, its workspaces are on EFS."** Access turns EFS on for no workspace at all. What it does turn on is the Compliance API for the organization. Access is also not something the organization can remove by itself: only a request to the Anthropic account team takes it away.

**"EFS can be limited to certain models or requests inside a workspace."** The unit is the workspace. Where EFS is on, it applies to every request to every model. Traffic is split by giving it separate workspaces, and the Default Workspace can't use EFS.

**"A Business Associate Agreement (BAA) covers an EFS workspace."** EFS is not a HIPAA-eligible service and falls outside the BAA, so protected health information (PHI) must not be sent to a workspace that uses it. PHI workloads go in a separate organization with HIPAA readiness turned on. HIPAA readiness needs a BAA with Anthropic, and that BAA rules out EFS on two other platforms.

**"A customer-managed key is required, and can be detached later."** Both halves are false. The key is the one optional step, and attaching it is permanent. It also turns off some features and can permanently turn on Access Transparency, which records Anthropic personnel access to covered data.

**"EFS costs nothing to run."** Anthropic makes no charge for EFS, but the cloud provider bills for storage, reads, writes, and key operations, along with any applicable network transfer. Anthropic accesses the bucket from its own regions, and that can affect transfer costs.